**Where in the Amazon Bedrock console do I click to ask for zero data retention for our end customers?**

Sign in to the AWS account you're setting up and open **Trusted access programs** in the Amazon Bedrock console. From there:

1. Find the **Zero Data Retention for Platforms** card and click **Request access**.
2. Click **Generate token** and copy the application token.
3. Click **Continue to Anthropic**, which makes AWS open the Anthropic Verification Portal.
4. Paste the application token when the portal prompts for it, then click **Continue**.

Should the card or its **Request access** button be absent from the page, make the request with the AWS CLI.